A backend developer on a factory maintenance chatbot is asked to clean up an old link to a private sensor-log server. She can see the link in the Claude Console and read its details, yet she is unable to retire it.

Her role explains the symptom. The link is an MCP tunnel, a Claude Platform feature in research preview that routes traffic to MCP servers in a private network. With the developer role, a person can view the **MCP tunnels** page and tunnel details but cannot change them. Archiving a tunnel requires the admin role in the organization, as do creating tunnels, rotating the token, and managing certificates.

She should ask an organization admin to open the **MCP tunnels** page, select the workspace that holds the tunnel, open its row menu, and select **Archive**. The admin needs the right tunnel name, since archiving is immediate and permanent.